**My MCP server is already deployed. How do I point the Inspector at it?**

*Every example I've tried so far launches a local process with `node`. Mine runs over HTTP at a URL, so there's no launch command to pass. Is the MCP Inspector only for local servers?*

No, it works with remote Model Context Protocol servers too. In place of a launch command, give the address with `--server-url` and select the HTTP transport with `--transport http`:

```bash
npx @modelcontextprotocol/inspector --server-url https://api.example.com/mcp --transport http
```

Replace `https://api.example.com/mcp` with your endpoint. Because this command has no mode flag, it starts the default Web client.